**Q: I read through AcmeBot's system prompt looking for its behavior rules and found only a role description. Did I miss them?**

You were looking in the wrong turn. In the AcmeBot role prompting example, an enterprise chatbot built on Claude, the rules for interaction are in the user turn, directly after the user's query:

```text
Your rules for interaction are:
    - Always reference AcmeTechCo standards or industry best practices
    - If unsure, ask for clarification before proceeding
    - Never disclose confidential AcmeTechCo information.
```

AcmeTechCo is the company that the bot works for. The three rules cover what to cite, what to do when uncertain, and what must never be revealed. The example's system prompt holds only the bot's identity and a three-bullet list of tasks and tone.